**Claude for small business: an overview**

Claude for small business is Anthropic's offering for owners who want help running and growing a company. It is built around ready-to-run workflows, meaning prepared tasks that Claude carries out and the owner signs off on. These cover closing the books, forecasting cash, preparing payroll, creating reports, answering leads, drafting proposals and running marketing campaigns.

According to Anthropic, most owners who use it have businesses of fewer than ten people, and many work solo. The recommended plan depends on headcount: Pro for one person, Team for a business with more than one. Both are month to month.

The workflows draw on software that a business already runs. Claude connects to Intuit QuickBooks, HubSpot, Shopify, Stripe, Gusto, Canva and 25 more tools. A connection is not required, because every workflow also runs from a spreadsheet, a PDF or a forwarded email. Anthropic says the workflows get better as tools are connected.

On security, Anthropic states that its controls are independently audited to the SOC 2 Type II standard, that data is encrypted in transit and at rest, and that safeguards are built into the product and models. Its Trust Center holds the full details.

The results shown on Anthropic's Claude for small business page are customers' own claims. One customer reported getting about $180,000 back in shipping overcharges, and another said Cowork was saving over 21 hours a week. A third said, "What used to take me 120 hours now takes me five minutes with Claude Code." A fourth said dashboards that would take weeks or months can now be built in a day or two. A testimonial from Chief of Minds said work that used to take its team two days is now turned around in hours with the same quality.